Only two things may appear above the freshness banner on the page: a safety-flagged record or a blocked safety status. Otherwise the banner leads, and it is never pushed into a footnote. Counts come with example rows, and all numbers, trend points and header counts included, trace to computations in the figures block defined by `computed-figures.md`. The look stays within the `artifact-style.md` house style and adds no new palette. Publishing does not relax any of this for live dashboards in the Claude for Manufacturing plugin.